Nobody on the current team of a stadium seat-upgrade assistant has ever seen a warning email about the company's bucket. The app runs on Claude Platform on AWS, and the colleague who originally set up the organization moved to another department.

That colleague is the likely recipient. When a customer-owned bucket for Enterprise Frontier Safeguards (EFS, beta) fails a check, the address Anthropic uses depends on the platform. In general, it usually emails the organization's members who can manage encryption keys. On Claude Platform on AWS, and on Claude Models on Google Cloud (Anthropic managed), it instead usually emails the person who completed the organization's setup. **Draining** buckets, which a workspace used before but none uses now, are included.

The team can ask that person to forward such messages. Because the email is usual rather than guaranteed, for an Amazon S3 bucket they should also watch for new objects under `slab/` or `safeguards-data/slab/` while sending requests.